Finding your Cowork files in two places after choosing a new location is normal, because Claude Desktop copies them and leaves the originals behind. Hold off on deleting the earlier location: projects that have a folder in it continue to work from there, so it must stay while you need them. This is what happens when you change the storage folder in Settings.